**Windows build 22000 and the same-version package replacement**

Windows build 22000 is a cutoff when an administrator replaces the standard Claude Desktop on third-party (3P) package with an offline package of the same version. On a device below that build, Windows 10 for example, the administrator leaves the package in place and contacts their Anthropic representative. The same response applies when a user's profile can't be inspected, for example because its profile container isn't attached or access is denied.